Claude in Amazon Bedrock opened to all Amazon Bedrock customers on April 16, 2026. At that opening, two models were available self-serve from the Bedrock console: Claude Opus 4.7 and Claude Haiku 4.5. Requests go through the Messages API endpoint at `/anthropic/v1/messages`. The April 16 release covered 27 AWS regions and offered both global and regional endpoints.